A founder of a fintech startup ran a careful model comparison at launch and filed the report. Since then her product has gained three features, and every model aces half the old tasks.

Rogo, which operates an AI platform for investment banks, private equity firms and other financial firms, keeps its eval (its set of test tasks for models) current in two ways. It adds tasks that prove each new capability its product gains, and it retires the tasks that every model now passes. Alex Wang, Applied AI at Rogo, said, "Treat the eval as a product, not a one-time report." Anthropic's article "How to evaluate new models: four best practices from six teams" cites Rogo in arguing that an eval needs upkeep like any other tool. The founder can write tasks for her three features and drop the universally passed ones.